**Q: Syntax for adding evidence to an open matter in the claude-for-legal employment plugin?**

Run `/employment-legal:investigation-add`, give the matter name or its slug, and then paste or attach the data. The skill's argument hint reads `[matter name or slug, then paste or attach data]`.

With pasted interview notes:

```
/employment-legal:investigation-add [matter name]
[paste interview notes]
```

With an attached email export:

```
/employment-legal:investigation-add [matter name]
[attach email export]
```

The bracketed parts are placeholders for your own matter and material. The skill belongs to the Employment Counsel plugin (employment-legal) in Anthropic's anthropics/claude-for-legal repository, and it adds whatever you supply to the log of that open investigation. Documents, interview notes and observations are all accepted kinds of data.